A logistics dashboard has a shipment lookup tool, and its developer wants to control whether Claude invokes it directly or through scripts running in a sandbox. The Claude API's `allowed_callers` property restricts which callers can call a tool. It belongs to programmatic tool calling, in which code inside the code execution sandbox calls tools. To permit both routes, the lookup tool's definition includes:

```json
"allowed_callers": ["direct", "code_execution_20260120"]
```

Not every tool accepts this. `mcp_toolset`, the MCP connector's tool type, doesn't support `allowed_callers`, and the wait tool (`wait_20261101`) returns a 400 error for it. The computer use and browser use toolsets, `computer_toolset_20260801` and `browser_toolset_20260801`, accept only `["direct"]`; listing a code execution caller on them gets an `invalid_request_error`. If the dashboard also drives a browser through that toolset, sandboxed code can't call those browser tools.